**Checklist: audit code that reads values back from Claude Platform**

Dashboards, alert rules, and sync scripts depend on where a value is stored and how it is spelled. Three values changed in mid-December 2026. Search your code for each one.

**1. Compaction usage in API tracing**

- Look for: queries on the `anthropic.compaction` span that read a model name or token counts.
- What changed: from December 16, 2026, a compaction in a Claude Managed Agents session had its model and token usage on the spans for its model requests.
- Action: point those queries at the compaction's model request spans.

**2. Destination URLs in the Compliance API Activity Feed**

- Look for: parsers of `platform_telemetry_destination_created` and `platform_telemetry_destination_updated` activities.
- What changed: from December 16, 2026, these activities recorded the scheme, the host, and any port of each destination URL and nothing more, such as `https://collector.example.com`.
- Action: accept both shapes. Activities recorded earlier keep the whole URL, so one history can contain long and short forms.

**3. Scan reasons in the Plugins API**

- Look for: string comparisons on `content_scan.reason`.
- What changed: the Plugins API left beta on December 14, 2026, and stopped requiring the `ce-plugins-2026-09-01` beta header. Responses to requests without that header used underscores, so `credential-exposure` became `credential_exposure`.
- Action for direct HTTP calls: when you remove the beta header, include a valid `anthropic-version` header, which such a request must have, and expect underscores.
- Action for SDK and `ant` CLI users: releases that send the beta header get hyphens. Review the comparisons before upgrading, not afterward.